An organization on Claude for Government that distributes new Claude Desktop versions on its own can keep the app from fetching and installing updates by itself on macOS and Windows. That is the only situation in which automatic updating should be stopped. The switch that does it is **Block automatic updates** on the admin portal's **Config** page, and it stays off until an administrator turns it on.